**Q: How do I kick off raw recording with the Zoom Meeting SDK on Linux?**

Check first, then start. In the pattern from the Zoom plugin's Meeting SDK Linux reference (anthropics/knowledge-work-plugins), you get the `IMeetingRecordingController` from the meeting service pointer, `m_pMeetingService`, and call `CanStartRawRecording()`. Only when that returns `SDKERR_SUCCESS` do you call `StartRawRecording()`, and after that you subscribe to raw data. Any other result means the app needs host status, co-host status or recording permission.

```cpp
void CheckAndStartRawRecording() {
    IMeetingRecordingController* recordCtrl = 
        m_pMeetingService->GetMeetingRecordingController();
    
    SDKError canStart = recordCtrl->CanStartRawRecording();
    
    if (canStart == SDKERR_SUCCESS) {
        recordCtrl->StartRawRecording();
        // Now subscribe to raw data
    } else {
        std::cout << "Need host/cohost/recording permission" << std::endl;
    }
}
```